**Q: Switched to `allowedAdminConsoleOrgUUIDs`, removed `forceLoginOrgUUID`, and Claude Code still refuses to start with our Anthropic API key. What did I miss?**

Look for `forceLoginMethod` in the computer's managed settings. While that setting is present, Claude Code won't start a session that has an Anthropic API key, and changing its value won't help: it has to be removed, whatever it's set to. Taking out `forceLoginOrgUUID` was the right first step, since that setting makes Claude Code ignore `allowedAdminConsoleOrgUUIDs`, but both need to go. One other case produces a similar symptom: if the developer's sign-in to your organization has ended, Claude Code doesn't start even with a key until they deal with the ended sign-in.